AI Fluency for Scientists (beta, Claude Academy) includes a data-sharing exercise with seven cases to sort:

- a collaborator's unpublished data, sent by email
- an error-message screenshot with patient sample IDs in the background
- the lab's own mouse cell line results, with no outside agreements
- human genomic data held under a controlled-access agreement
- a rare disease study table with names removed but ages and dates kept
- a result the lab may want to patent
- a script with a password or API key in it

The exercise assumes the institution has approved an AI tool for unpublished research but not for patient data.